During an on-call shift, Kenji finds that a tunnel has started rejecting all MCP traffic. A teammate ran a cleanup earlier that retired the tunnel's only active CA certificate. The teammate had assumed the request would be refused if nothing was left, and it went through.

This is how the Claude API's Tunnels API behaves. Its Archive Tunnel Certificate endpoint, `POST /v1/tunnels/{tunnel_id}/certificates/{certificate_id}/archive`, permits archiving the last non-archived certificate of a tunnel. The consequence is that the tunnel rejects MCP traffic until a new certificate is added.

Kenji's fix is to add a new certificate to the tunnel. For later cleanups, adding the replacement before archiving the old certificate avoids leaving the tunnel with none. The Tunnels API is in research preview, requires the `anthropic-beta: mcp-tunnels-2026-06-22` header, and may change without a deprecation period.